The field-watch database is the team's Notion destination for the output of Field monitor, a Claude Managed Agents quickstart. The last numbered step of the agent's prompt has it write a dated digest page there. The prompt also defines what deserves a place on that page. A blog post saying "we shipped this in prod and here's what broke" is signal, whereas a paper restating a known result with a new benchmark is noise.